Rejected requests greet a freight broker's team the day they let Claude work in a desktop dispatch program and on carrier websites. Their custom rate tools run fine through the same result builder, which copies only the call's ID.

Computer use and browser use are toolsets in the Claude API, each made up of member tools. A member's `tool_use` block gives the member in `name` (`screenshot` or `navigate`, for example) and adds `toolset_name`, which is `"computer"` or `"browser"`. The team's dispatcher should route on both fields.

The matching `tool_result` must repeat the same `toolset_name`, since a member result that leaves it out is rejected:

```json
{
  "type": "tool_result",
  "tool_use_id": "toolu_01",
  "toolset_name": "browser",
  "content": [{ "type": "text", "text": "Carrier page loaded" }]
}
```